**The `email` claim may hold a relay address**

The `email` claim in an ID token from signing in with Claude (Beta Service) contains the address on the person's Claude account. That address can be an Apple relay address, on either `private.icloud.com` or `privaterelay.appleid.com`. Messages that the app sends to it might not arrive, so the app should ask the person for a contact address.